**Q: I'm new to administering Claude at my company. Can any admin just open the Enterprise Admin Console and start managing Claude Desktop, or is it limited somehow?**

It is limited in two ways. First, the Enterprise Admin Console is for organizations that run Claude Desktop on third-party clouds, where model requests go to an inference provider on Amazon Bedrock, Google Cloud, or Microsoft Foundry. Second, it becomes available only once Anthropic sets up an organization for that deployment. If your company runs such a deployment but Anthropic hasn't yet set up its organization, that step has to come first. Anthropic announced this optional web console in beta on September 8, 2026.